Kenji is retiring from a water resources office in the spring, and he is the only Primary Owner of its Claude for Government organization. He wants someone else able to take over.

An organization has three roles, which decide what a member can manage: User, Owner, and Primary Owner. It should keep at least two Primary Owners, so that one can always promote a replacement. Kenji opens **Users** in the organization's admin view and chooses **Primary Owner** from a colleague's **Role** dropdown. If directory groups set roles through directory sync (SCIM), he changes the group in the identity provider instead, because a role set by hand can be overwritten.

Tenant administrator, the person who manages the agency's whole deployment, is separate from these three roles.